**A teammate wants to disable `check_jti` because our Claude API token refreshes keep failing with `jti_reused`. We use a token file. Good fix or bad idea?**

Try faster rotation first. With Workload Identity Federation, the Anthropic SDK rereads `ANTHROPIC_IDENTITY_TOKEN_FILE` at each exchange, and by default a JWT with a `jti` claim works only once. Writing a new identity token well within the lifetime of the minted Anthropic token keeps the file ahead of the SDK's refresh schedule, whose first attempt comes 120 seconds before expiry.

Treat disabling `check_jti` as a last resort, meant for token sources that cannot rotate that often. The setting belongs to the federation issuer (the registered identity provider), so turning it off removes replay protection for every federation rule on that issuer.